**A 7x increase in employee adoption**

A rise of more than 700% in employee adoption of Claude, summarized in a headline as 7x, followed one company's decision to link Claude with its internal business systems over MCP. The spike in usage came once MCP servers for Gong, Salesforce and internal data systems were switched on. The company was Workato, and the figures appear in Anthropic's case study, which calls Workato one of its own most enthusiastic adopters.